An outsourcing firm has just signed a retailer with dozens of stores, and Mei, the engineer on the account, needs a similar waiting line for each store. Creating them one at a time looks tedious, and she will have to tear them all down when the contract ends.

The Zoom Contact Center API has a bulk path for this, `/contact_center/queues/batch`. POST on it batch-creates queues with a template, and DELETE on it batch-deletes queues. To see which queue templates exist, Mei lists them, then fetches a single one by its ID:

```
GET    /contact_center/queue_templates
GET    /contact_center/queue_templates/{queueTemplateId}   getQueueTemplate
POST   /contact_center/queues/batch
DELETE /contact_center/queues/batch
```

The Contact Center reference in the Zoom plugin of anthropics/knowledge-work-plugins lists these four operations under the Queues tag, with the base URL `https://api.zoom.us/v2`.